Building a read-only overview of Claude use for a university IT department, a developer calls several endpoints and collects different permission errors. One name shows up in all of them:

```text
Needed one of: ['read:compliance_activities', 'read:org_audit']
Needed one of: ['read:compliance_org_data', 'read:org_audit']
Needed one of: ['read:compliance_user_data', 'read:org_audit']
```

In the Claude Compliance API, a scope is a permission carried by a key, and `read:org_audit` is a read-only audit scope that covers every Compliance API read endpoint. For that reason it appears in the `Needed one of:` list of 403 `permission_error` scope errors from read endpoints, next to the endpoint's own scope.

Any one listed scope is enough, so the developer does not need both. A key carrying `read:org_audit` satisfies all three reads above. It is read-only, and a delete endpoint names its own required scope under `Needed:`.